**I'm new to advisor tech. What does Zocks actually do with the things clients say to their advisors?**

According to its Claude Marketplace listing, Zocks, an AI assistant for financial advisors, gathers what clients tell their advisors into one client profile that the whole firm can act on. The listing then names three ways that profile is put to work. First, Zocks looks across the book, meaning the firm's existing clients, for growth opportunities and service gaps. Second, it flags life events so that someone can reach out. Third, it keeps CRMs, plans, and follow-ups current automatically.